The Euromonitor Passport listing in the Claude marketplace makes several claims about its connector, which brings Euromonitor International's market intelligence into Claude. It says the connector cuts the time spent finding and validating data and moves users from question to decision faster. It also says users stay in their workflow, because research, analysis, and drafting all happen in one place.